**I ported from Java to Python. Is history still cleaned up after a fallback?**

*The Claude Java SDK dropped leftover tool calls from the refused model's part of a turn. I figured `BetaRefusalFallbackMiddleware` in Python does the same.*

It doesn't. In the Python, TypeScript, and Ruby SDKs, the client-side refusal fallback middleware (beta) removes only the `fallback` blocks, which mark where one model handed over to another. Nothing else in that turn is removed. After a fallback partway through a stream, leave out these blocks yourself when they come before the turn's last `fallback` block: thinking blocks, `connector_text`, every `tool_use`, and each `server_tool_use` with no result. The C#, Go, and Java middleware removes that set for you, which explains what you saw before the port.